**Our Terraform only defines Claude agents, skills and some memory entries. Does it matter much where the state file goes?**

It does. State for the Anthropic Terraform provider (`anthropics/anthropic`, in beta) holds three kinds of Managed Agents content in plain text: system prompts, memory content and inline skill files. Anyone who can read the state can read your agents' instructions, stored memories and those skill files.

Keep the state in a backend that is encrypted and access-controlled. Secrets have a separate mechanism in this provider: they go in write-only arguments, whose names end in `_wo`, supplied from variables declared with `ephemeral = true`. Also keep API keys and tokens out of the provider block, because a saved plan would hold them.